When refused requests are never retried even though the client-side fallback middleware (a beta Claude Platform SDK feature for resending refusals to listed fallback models) is set up, check which method the code calls. The middleware leaves calls outside the beta namespace alone and lets them pass unchanged. Switching the call to the beta Messages method fixes this cause, for example by calling `client.beta.messages.create`.